Where a Microsoft Foundry deployment is hosted determines which Claude models can operate a browser or desktop through the Python and TypeScript SDK classes. Hosting on Anthropic covers 14 models, among them Claude Opus 5.6 and the Fable and Mythos families at versions 5.2, 5.1, and 5. Hosting on Azure leaves those out and covers seven: Claude Haiku 5.5, Sonnet 5, Sonnet 5.5, Sonnet 5.6, Opus 4.8, Opus 5, and Opus 5.5. In both cases, the browser and computer use SDK toolsets are a Messages API beta.